After creating a workspace as organization admin in the morning, Kwame turns to the agents for his crossword-hint app. He suspects that Terraform is still acting with admin rights, and he wants ordinary workspace access for the resources that have no `provider` line.

His suspicion is reasonable. At a terminal, the default (unaliased) block of Anthropic's Terraform provider uses the active `ant` profile, and every `ant auth login` makes its own profile active. To put a workspace login for the Claude API back in that slot, he runs:

```bash
ant profile activate default
```

If no profile named `default` exists yet, he runs this instead:

```bash
ant auth login --profile default
```

A variable earlier in the credential lookup order, such as `ANTHROPIC_API_KEY`, wins over a login, so Kwame unsets it if his shell exports it.